# Design note: hooks for a plugin listed in the Claude plugin directory

**Goal.** Our plugin's hooks should load in Claude Code and get through the Claude plugin directory's validation and scan without avoidable findings. Our organization has Verified status.

**Where hooks are declared.** Everything goes in `hooks/hooks.json`, which Claude Code loads on its own. We won't name it in the `hooks` field of `plugin.json`, since doing so draws a warning.

**File shape.** The file is valid JSON with a `hooks` object at the top level. A `modules` array for a mod is also permitted, alone or alongside `hooks`. We use only events and types from the hooks reference, and every HTTP hook gets an `https://` URL. A violation blocks the plugin, and malformed JSON is reported as **hooks.json is invalid**.

**What hooks run.** The validator reads through plain shell scripts and nothing else. A hook that runs a non-shell plugin file, gives a whole directory to an interpreter, or runs a shell script that calls another file is held for a reviewer as **Scripts the validator couldn’t follow**. Our hook logic therefore lives in shell scripts, with each path written as `${CLAUDE_PLUGIN_ROOT}/<file>`. Claude Code sets that variable to the plugin's installation directory.

**Rejected options.** The scan refuses each of these in a new plugin, or in an update that adds it, as **Installs code in a way the directory can’t check**:

- Running a file with `bun` or `deno`, which can download its imports. `node` or `bun --no-install` fixes that finding, though a non-shell file is still held.
- Fetching code with `git clone` or `brew install`. We ship the code ourselves or ask users in the README to install it.
- Changing package manager settings, as `npm config set` does. Such commands are removed.